Suppose Claude Sonnet 5.6 runs a coding task and is set to consult Claude Opus 5.6 for a plan mid-generation. Opus 5.6 only advises here, yet the whole request fails if the organization or workspace doesn't satisfy that model's data retention requirement. The required period is 30 days, unless the organization qualifies for zero data retention with such models. This is the rule for Covered Models, and Claude Platform applies it to the advisor role of the beta advisor tool too.